**Specific feedback and explicit references in a Claude Code session**

A prompt that builds on earlier work in a Claude Code session should name that work, for instance "Using the authentication middleware from earlier, now add role-based permissions." Users also need to learn which information Claude Code keeps during a session and which has to be repeated. When correcting output, "The error handling is too generic—add specific validation for email format and password length" leads to better improvements than "fix the validation," according to Anthropic. Its guide on scaling agentic coding files these habits under context management and the feedback loop.